Bare-key bindings in Claude Code, meaning a letter, digit or Space bound with no modifier in `~/.claude/keybindings.json`, do not block typing in text fields inside dialogs or panels. The `Other` answer to a question Claude asks is one such field. As long as the field has focus, a printable key pressed without Ctrl, Alt or Cmd is delivered to the field, and Claude Code does not match it against your bindings.